`GIT_TERMINAL_PROMPT=0`, `BatchMode=yes` and `GCM_INTERACTIVE=never` are settings that a Claude Code self-hosted runner (public beta on Team and Enterprise plans) applies to its built-in clone and fetch. The first stops git from asking for a username or password. The second is passed to SSH, appended to your `GIT_SSH_COMMAND` if you set one, so SSH asks for neither a passphrase nor host confirmation. The third keeps Git Credential Manager from opening a sign-in dialog. Whatever git credential mechanism you configure must therefore work without a prompt. The runner doesn't pass these settings into the session's environment.